Graduate students keep a thesis-feedback chat with Claude going for a whole chapter. The developer counts the visible words in one long thread and can't match them to the much larger input that each new request reports.

Part of the difference is reasoning from past turns. Claude returns its thinking, the work it does before answering, in thinking blocks. Earlier thinking blocks stay in the conversation and count as input, so they take up context alongside the students' drafts and Claude's comments.

Thinking block clearing is the Claude Platform feature that frees that space, and it suits a chat that runs as long as this one. Trimming the blocks by hand is the wrong substitute. Thinking blocks are meant to be sent back unchanged, even the empty ones, and they are required when returning tool results.